# Timeline: Claude Code Workflow Features Across Three Releases

This timeline follows additions to Claude Code, Anthropic's agentic coding tool, in version order.

## 2.1.101

The `/team-onboarding` command appeared. It draws on your local Claude Code usage to generate a ramp-up guide for a teammate.

Remote-session features, `/ultraplan` among them, became easier to start. They previously required web setup first, and this release made them auto-create a default cloud environment. Plan mode was adjusted as well: the "Refine with Ultraplan" option is hidden for a user whose org or auth setup can't reach Claude Code on the web.

## 2.1.105

Worktree handling changed in two ways. A new `path` parameter on the `EnterWorktree` tool made it possible to switch into an existing worktree belonging to the current repository. Cleanup of stale agent worktrees began removing those whose PR had been squash-merged, which had been retained indefinitely until then.

Plugins gained support for background monitors. A plugin declares them with `monitors`, a top-level key in its manifest, and auto-arming happens either at session start or when a skill is invoked.

## 2.1.108

Built-in slash commands became reachable by the model itself. With this release of Claude Code, the model can discover and invoke commands like `/init`, `/review` and `/security-review` by way of the Skill tool. The release also added `/undo` as an alias, meaning a second name, for `/rewind`.